**Admin API, version 2026-10-21: where did `group_id` go on group members?**

Use `rbac_group_id`. In Claude API version `2026-10-21`, the Admin API stops returning `group_id` on RBAC (role-based access control) group members, and `rbac_group_id` is the field to read in its place.

The change shows up in two places. One is the group member objects themselves. The other is the response you receive after removing a member from a group, which is easy to miss if your script logs or checks the group ID after each removal. Change both code paths to `rbac_group_id` when you start sending `anthropic-version: 2026-10-21`.